**How to write a local service ad with the ad-manager skill**

These steps follow `reference/ad_copy.md`, the ad copy guide in the ad-manager skill of Anthropic's Small Business plugin.

**Start with the owner's voice.** Claude is instructed to read the shared voice profile first. An ad goes out under the owner's name in front of their neighbors, and the guide rates generic ad-speak in a local market as worse than running nothing.

**Build the ad in four parts.**

1. Say who the ad is for, using their own words. The guide prefers "Bergen County homeowners" to "valued customers."
2. Name the actual problem, and be specific. "AC quit in the middle of a heat wave" is stronger than "HVAC issues."
3. Say what happens next. This should be a real, small step.
4. Close with one call to action, not three. A call to action (CTA) is the thing the reader is asked to do, such as "Book a time."

**Cut the body.** On most placements the body copy stays under 40 words. The stated reason is that people are scrolling.

**Remove claims the owner cannot stand behind.** Never state a response time the owner cannot meet. Once "We answer in 15 minutes" is written into an ad, it becomes a promise the owner will be held to. Superlatives the owner cannot back should also go. According to the guide, "Best in the county" invites a challenge and reads as noise.